**Building the URL for a group's members: no organization UUID**

A developer who has just listed roles at `/v1/compliance/organizations/{org_uuid}/roles` might expect groups to sit under an organization too. In the Claude Compliance API they do not. Enumeration begins at `https://api.anthropic.com/v1/compliance/groups`, which has no organization UUID, and continues with one members request per `rbac_group_...` ID from that response. This cURL call is the second step, List Compliance Group Members, authenticated with a Compliance Access Key:

```bash
curl --fail-with-body -sS -G \
  "https://api.anthropic.com/v1/compliance/groups/rbac_group_01P9qRsTuVwXyZa2BcDeFgHjK/members" \
  -H "x-api-key: $ANTHROPIC_COMPLIANCE_ACCESS_KEY" \
  -H "anthropic-version: 2026-10-21"
```

The first step, List Compliance Groups, uses the same two headers.